Marguerite manages products at a consulting firm and is deciding which of her team's Claude API features should be able to look things up online. Her candidates include a weekly industry digest, a claim checker for slide decks and a helper for niche technical questions.

Claude's built-in web search tool works best for four kinds of work: current events and recent developments, specialized information that is not in Claude's training data, fact-checking and finding authoritative sources, and research tasks that require up-to-date information. The digest depends on recent developments, the claim checker is fact-checking, and the niche helper fits when its subject lies outside Claude's training data. Her developers include the tool's schema in the `tools` array of those API calls, once the organization has enabled the Web Search tool at https://platform.claude.com/settings/capabilities.